Each night a support engineer's service writes logs into dated subfolders, and he asks Claude Code to empty them. The paths are relative and sit inside his project, yet commands like these aren't approved by his allow rule:

```bash
rm -rf logs/*/*
rm -rf logs/*/
cd logs && rm -rf a/*
```

Claude Code treats some `rm` and `rmdir` targets that end in `/*` or `/*/` as critical paths, the protected category that covers directories such as the filesystem root, the home directory and the working directory. These three count because Claude Code can't tell before the command runs which directories they reach. The rule covers some targets with those endings, not every one.

A removal recognized this way can't be approved by an allow rule or by a `PreToolUse` hook returning `"allow"`, and the session's permission mode decides what happens to it.